**If my tool throws an exception halfway through a Claude conversation on Bedrock, should I just abort the whole request?**

There's no need to abort, because a failure can be reported to Claude as a tool result. The `run_tools()` Python helper in the Claude Academy Amazon Bedrock course handles both successful executions and errors gracefully. It calls `run_tool`, the function that executes a requested tool, inside a try block. When the call works, it puts `json.dumps` of the output into the `toolResult` part. When the call raises, it puts the error text into the `toolResult` instead.

Either way, the outcome is wrapped in the JSON structure Claude expects, with the tool use ID matching the original request and a status indicating success or error.